Prompt injection, meaning malicious instructions hidden in document content, has been shown in testing to manipulate Claude for Word in three ways. The add-in can be led to extract and share sensitive information, through web searches that contain sensitive data or through file system access that exposes proprietary information. It can be led to modify critical content such as contract terms or financial figures. It can also be led to perform destructive actions without verification when it is allowed to act unsupervised.